After sorting a season's worth of pole-inspection reports, a power utility's agent decided some deserved a second pass and launched it, while the client had already noted "the job" as over. A Claude Managed Agents (beta) session can hold more than one dynamic workflow run, a job the agent starts for work with many pieces. The agent takes a turn after each run ends and may start another in that turn. A run is open from `workflow_run.created` until `workflow_run.status_ended`, and `workflow_run_id` pairs the two events. A set of IDs follows any number of runs, which one flag cannot do. In TypeScript:

```typescript
const openRuns = new Set<string>();
// inside switch (event.type)
case "workflow_run.created":
  openRuns.add(event.workflow_run_id);
  break;
case "workflow_run.status_ended":
  openRuns.delete(event.workflow_run_id);
  break;
```

A `workflow_run.error` does not end a run, so it leaves the set unchanged.